Returning `a + b` directly from an addition tool is a mistake to avoid, as is returning a bare dictionary or object from a weather tool. Numbers get wrapped with `str(a + b)` in Python or `String(input.a + input.b)` in TypeScript. Objects get serialized with `json.dumps({...})` or `JSON.stringify({...})`. The resulting string becomes one text content block in the result for Claude. This encoding step applies to tools executed by the tool runner, the beta feature of Anthropic's SDKs that automates tool use.